# Code review: a debug print in a Kotlin MCP server

**Context.** This change touches a Model Context Protocol (MCP) weather server that is built with the MCP Kotlin SDK and talks to its client over STDIO (standard input and output). The author added one line to the helper that fetches weather alerts:

```kotlin
suspend fun HttpClient.getAlerts(state: String): List<String> {
    println("Fetching alerts for $state")   // added in this change
    val alerts = this.get("/alerts/active/area/${state.uppercase()}").body<AlertsResponse>()
    // mapping of alerts.features to text is unchanged
```

**Blocking: remove the `println()`.** It writes to stdout by default, and stdout is already in use. The server's transport is built on it:

```kotlin
val transport = StdioServerTransport(
    System.`in`.asInput(),
    System.out.asSink().buffered(),
)
```

Anything else that is written to stdout corrupts the JSON-RPC messages and breaks the server. A STDIO-based Kotlin MCP server must never call `println()`.

**Suggested fix.** Send the message through a logging library that writes to stderr or to files. That is the recommended logging practice for Kotlin MCP servers.

**On the author's comment, "our other server logs to stdout and works."** That other server is HTTP-based. Standard output logging is fine there, since it doesn't interfere with HTTP responses. The ban covers STDIO-based servers, and this is one of them.

**Approved as is.** The rest of `getAlerts` matches the quickstart version. It is a suspend extension function on Ktor's `HttpClient`, it uppercases the state before placing it in the `/alerts/active/area/` path, it reads the body as `AlertsResponse`, and it turns each alert feature into one formatted string in the returned list.